An operations administrator, Marit, sees a removal request for a skill revision fail with HTTP 400. Her error handler prints only the status number, so she cannot tell one kind of 400 from another.

The request goes to Delete Skill Version in the Claude API's beta reference, `DELETE /v1/skills/{skill_id}/versions/{version}`. This endpoint lists two specific error codes, and both arrive with status 400:

- `claude_code_key_creator_not_member`
- `organization_on_hold`

Because they share a status, the number alone does not separate them. The code is found in the response body, as the value of `error.details.error_code`. Marit updates her handler to read that field and print it next to the status. She also keeps a fallback branch, since this method, like any other in the Claude API, can return the general HTTP errors too.